**I expected a permissions error if we lack access to enrollment links**

*Calling `POST /v1/user_profiles/{id}/action_urls` on the Claude API gives "not found". Surely a disabled feature would have its own status?*

It doesn't. Creating Verification Portal enrollment links has to be enabled for your organization, and when it isn't, the call returns `404`. A user profile ID that can't be found produces the same `404`, so check the ID first. If the ID is right, link creation may not be enabled for your organization.

You may not need the call at all. A platform can skip enrollment links when creating them isn't enabled for its organization, or when none of its end customers needs an Anthropic program, such as the Cyber Verification Program, through the platform.